Clicks, users and conversions are separate measures, and a reading of click data should not treat a click as a user or as a conversion. For aggregate Clarity click heatmaps and for click distributions at the level of individual elements, Automations.app's Microsoft Clarity Skills plugin in the Claude marketplace provides a skill that interprets them while keeping clicks distinct from both. Its name is clarity-click-heatmaps.